**Too many thinking blocks**

An application may find Claude Sonnet 5 producing thinking blocks more frequently than it wants, something that can happen when the system prompt is long or complicated. A developer can add an instruction like this and then measure how performance changes:

```text
Thinking adds latency and should only be used when it will meaningfully improve answer quality, typically for problems that require multistep reasoning. When in doubt, respond directly.
```

This works because the triggering of adaptive thinking responds to prompting.